**Preparing AssemblyAI to receive 16kHz Zoom RTMS audio**

A sample rate of 16000 is what the Zoom plugin's RTMS example gives AssemblyAI, matching the 16kHz audio it requests from the `@zoom/rtms` client. Setup begins by importing `AssemblyAI` from `assemblyai` and supplying `process.env.ASSEMBLYAI_API_KEY` as the `apiKey` option. Inside the webhook handler, a transcriber is made and `connect()` is called on it. The factory that produces the transcriber is `aai.realtime.createService`.

```javascript
const aai = new AssemblyAI({ apiKey: process.env.ASSEMBLYAI_API_KEY });
const transcriber = aai.realtime.createService({ sampleRate: 16000 });
transcriber.connect();
```